Base pricing for Claude Sonnet 5 is quoted per MTok, meaning per million tokens. Input costs $2 / MTok and output costs $10 / MTok, so a generated token is five times as expensive as a token sent in. The Batch API takes 50% off both sides, which brings the rates to $1 for a million input tokens and $5 for a million output tokens.